Removal and reordering are the two redirect URI edits on a live Sign in with Claude app (beta) that involve no new address. Neither one starts a review, and ordinarily neither needs any domain to be proven. There is one exception. While a review of the app is in progress, every redirect URI change, including deleting an entry or shuffling the list, requires the homepage to be on a proven domain, meaning one whose ownership you've verified in the Claude Console.